**A row of hotels that glides off the screen**

Sam wants a swipeable row of hotel cards in Claude on mobile to slide right to the phone's edges while moving, yet stop with each card clear of them.

The row is an inline carousel in an MCP App, an interactive interface inside Claude's conversation. Borderless mode, chosen by setting `_meta.ui.prefersBorder` to `false`, works well for carousels and other horizontally scrolling content, since it runs edge-to-edge with no host padding. Unset, content renders bordered on mobile.

Sam then applies the host's left and right safe area insets, which are pixel values, as `scroll-padding-inline`. In this JavaScript, `scroller` is the scroll container:

```js
const { left, right } = hostContext.safeAreaInsets;
scroller.style.setProperty("scroll-padding-inline", `${left}px ${right}px`);
```

Cards at rest sit clear of the device edges but can scroll underneath them.